Two questions decide whether a streamed event holds text to display: is it a content block delta, and is that delta text? With the beta tool runner in Claude's C# SDK, where events come from the inner streams of `runner.Streaming()`, one method answers each. `streamEvent.TryPickContentBlockDelta(out var deltaEvent)` handles the first and `deltaEvent.Delta.TryPickText(out var textDelta)` the second.

```csharp
if (streamEvent.TryPickContentBlockDelta(out var deltaEvent)
    && deltaEvent.Delta.TryPickText(out var textDelta))
{
    Console.Write(textDelta.Text);
}
```